**Restoring billing once the old operator is archived**

Billing resumes for a Linked billing app with an archived operator when customers link again with their existing user profiles and the back end overwrites its stored connection IDs and OAuth tokens. Several steps come earlier in this Claude Platform OAuth beta procedure. Customers are unlinked in the Claude Console. A fresh service account, belonging to the default workspace, is created with a federation rule. It's selected on the **Client authentication** tab through **Change** under **Operator service account**, confirmed with **Change service account**. The back end then authenticates as that account, and a few minutes pass before relinking.